An internal benchmarking dashboard sends the same prompt to several Claude models and groups failures by their wording. Every run asks for an answer without reasoning. One row, for Claude Mythos Preview, shows a failure that the developer's lookup table doesn't recognize.

The Claude API returns this text, as a 400 `invalid_request_error`, when Claude Mythos Preview is sent thinking type `"disabled"`:

```text
"thinking.type.disabled" is not supported for this model. Thinking defaults to adaptive mode when not specified; use "thinking.type.enabled" with "budget_tokens" for extended thinking.
```

The cause is that Claude Mythos Preview always thinks. The message gives two pointers: an unspecified `thinking` parameter yields adaptive mode, and extended thinking is requested with type `"enabled"` plus `budget_tokens`. For the dashboard, the remedy to record is to leave out `thinking` for this model and lower effort through `output_config.effort`.